**Unreachable permission rule warnings**

Detection of unreachable permission rules was added in Claude Code 2.1.3, released on January 9, 2026. The feature produced warnings in two places: in the output of the `/doctor` command and right after rules were saved. Each warning included the source of the rule concerned, together with actionable guidance on how to fix it.

```
/doctor
```